One request is enough to ask Claude both to look for articles and to analyze the best one in depth. In Python, the `tools` list needs two dictionaries, one describing a search tool and one describing a fetch tool, each with its own usage cap. Here they are `web_search_20250305` and `web_fetch_20250910`, passed to `client.messages.create` in the Anthropic Python SDK:

```python
import anthropic

client = anthropic.Anthropic()

tools = [
    {"type": "web_search_20250305", "name": "web_search", "max_uses": 3},
    {"type": "web_fetch_20250910", "name": "web_fetch", "max_uses": 5, "citations": {"enabled": True}},
]

response = client.messages.create(
    model="claude-opus-5-6",
    max_tokens=4096,
    messages=[{"role": "user", "content": "Find recent articles about quantum computing and analyze the most relevant one in detail"}],
    tools=tools,
)
```